Organizations that use rollup/aggregation rules in TRES Finance may need to compare the sum of individual transactions against a rollup entry, look at individual staking reward events or give auditors individual transaction hashes. The report for those tasks has a single 46-column raw_data tab built like the Transaction Ledger plus a Rollup Parent TX Hash column. It is Rollup Breakdown, API type `ROLLUP_BREAKDOWN`; for an organization with no rollups configured it contains nothing and is not relevant.